**Same failure message, instantly, on a fresh Argo CD sync. I corrected the setup error and cleared out the setup Job and its leftovers for our MCP tunnel (Claude Enterprise). Did my fix do nothing?**

Not necessarily. After you delete what a failed setup sync left behind, the next step is to start a new sync. When that new sync fails immediately and shows the message from the first sync, sync one more time. Two details identify this case: the failure comes right away, and the wording is the first sync's. The sequence assumes that you already corrected the error from the setup Job's log and deleted the `mcp-tunnel-setup` Job, service account, role, role binding and network policy.